Handed a sticky note that reads "set up the weekly research run," a junior developer at a parking-payments app has no checklist of what such a setup must say. The Field monitor quickstart for Claude Managed Agents gives a complete model to copy. Its deployment file, `deployment-weekly-field-digest.yaml`, has seven top-level keys:

```yaml
name: Weekly field digest
agent: "./agent.md"
environment_id: "./environment.yaml"
vault_ids: []
initial_events:
  - type: user.message
    content:
      - type: text
        text: |-
          Run your scan for the past 7 days and write this week's digest.
schedule:
  type: cron
  expression: "0 9 * * 1"
  timezone: America/Los_Angeles
budget:
  type: limit
  max_list_cost:
    currency: USD
    amount: "500"
```

In order, they are `name`, `agent`, `environment_id`, `vault_ids`, `initial_events`, `schedule` and `budget`. They label the deployment, point to the agent and environment files, list no vaults, supply the opening message, set a Monday 9:00 run and limit spending. The budget amount is in cents, so `"500"` is $5.